# Design note: a retry indicator for a Claude Code front end

**Goal.** Our interface wraps `claude -p --output-format stream-json` and should tell the user when Claude Code is retrying an API request.

**Signal.** After a request fails with a retryable error, Claude Code writes a `system/api_retry` event to the stream ahead of the retry. We recognize it by `type` equal to `"system"` and `subtype` equal to `"api_retry"`.

**Status line.** We render "attempt N of M, next try in X ms" from three integers: `attempt`, which counts from 1, `max_retries`, the total retries permitted for the cause of this failure, and `retry_delay_ms`, the milliseconds remaining until the next attempt. Since `max_retries` is tied to the failure's cause, we read it from every event. `session_id` tells us which session the event belongs to, and `uuid` identifies the event uniquely.

**Reason shown.** `error_status` gives the failed attempt's HTTP status code, but it is `null` if the API sent no HTTP response, so the label comes from the `error` category string. Its values are `authentication_failed`, `oauth_org_not_allowed`, `account_on_hold`, `billing_error`, `rate_limit`, `overloaded`, `invalid_request`, `model_not_found`, `server_error`, `max_output_tokens`, `cloud_credential_error` and `unknown`.

**Edge case.** The first event we see may not have `attempt` equal to 1. On Claude Code v2.1.246 or later, if a `401` or `403` rejects an `apiKeyHelper` credential, the first two retries happen without any event. Events begin with the third consecutive retry, and the silent retries are already counted in `attempt`.